# Recipe: print a session's event log in Claude Managed Agents (TypeScript)

**Goal.** See which events a Claude Managed Agents session has recorded, for example to check whether a custom tool call was ever answered.

**Pick the reader.** The TypeScript SDK gives two choices under its beta namespace. `client.beta.sessions.events.stream(session.id)` opens a live stream that a `for await` loop consumes as events arrive. `client.beta.sessions.events.list(session.id)` is the polling method, which suits a quick inspection script.

**Write the script.**

```typescript
import Anthropic from "@anthropic-ai/sdk";

const client = new Anthropic();

async function printEvents(sessionId: string) {
  const events = await client.beta.sessions.events.list(sessionId);
  for (const event of events.data) {
    console.log(`${event.type}: ${event.id}`);
  }
}
```

The awaited value is a wrapper, and the events are in its `data` property. That is why the loop reads `events.data`. Each entry exposes a `type` and an `id`.

**Interpret the output.** Two event types matter when tracing a custom tool. `agent.custom_tool_use` is the session's request, and it includes the tool's `name` and its `input`. `user.custom_tool_result` is the client's report of what the tool returned. Between them lies the developer's own code: for a permitted call, the client invokes a function such as `callTool(event.name, event.input)` and sends back the output. The platform doesn't execute a custom tool, so a permitted request with no result points to the client as the place to look.

A missing result isn't always a fault in the client. The request's `evaluated_permission` field decides whether the client should have run the tool, and the client sends no result for a call that was denied.